The Claude Enterprise Analytics API is where token usage and cost are available for Claude Enterprise. It fills a gap in Anthropic's Compliance API, whose session transcripts include no token usage, cost, or latency. The gap is the same for local sessions on users' machines and for remote sessions in the cloud. Transcripts hold conversation data instead: user prompts, assistant text, and tool calls with their results.